**Up to an hour: when the URL media toggle takes effect**

Up to one hour can pass between an admin's change and its effect on images sent by link. Linked images work by default: a developer picks `url` rather than `base64` as the source type of the `image` content block, except on Amazon Bedrock and Claude Models on Google Cloud (Google managed), which are base64-only. Admins on the Claude API, Claude Platform on AWS, or Claude Models on Google Cloud (Anthropic managed) can disable them, and no other platform has the control. It is named **Allow images and PDFs by URL** and sits on the **Capabilities** page of the Claude Console.